**Q: A colleague's Python poller has `auto_stop=False` in it. I was going to delete that as clutter. Does it matter?**

Keep it. When `client.beta.environments.work.poller()` in the Python SDK is used to give every Claude Managed Agents (beta) session its own self-hosted sandbox, the poller's part is to claim work from the queue so your code can launch a container. The stop call belongs to the sandbox that was launched, and that is the reason for passing `auto_stop=False`:

```python
async for work in client.beta.environments.work.poller(
    environment_id=environment_id,
    environment_key=environment_key,
    auto_stop=False,  # the launched sandbox owns the stop call
):
    await launch_container(work)
```

Here `client` is an `AsyncAnthropic` instance, and `launch_container` is your own function that starts the sandbox.